**Chatty question from a first-timer: my Managed Agents sessions just pile up and I have no idea when one stops working. How do people stay on top of this?**

Webhooks handle the visibility part. For Claude Managed Agents (beta), set up an alert for three moments: a session goes idle, a session reaches its budget (the spending cap set with `budget`), or a session terminates. When the alert is about an idle session, check why it went idle.

The pile-up is expected, since sessions are stateful and their transcripts persist until you delete them. Save the events you want to keep in your own logs, then delete the sessions you no longer need.